**Creating a custom subagent without the wizard**

Anyone looking for the `/agents` wizard should know that Claude Code v2.1.198 removed it. A custom subagent comes from an agent markdown file: write one yourself, or ask Claude to create it for you. A restart of Claude Code is needed to load the new subagent when the directory for these files was missing at the start of the session. That directory is `.claude/agents`.